**Keeping a retry off fast mode rates**

Standard speed and standard prices can be chosen for the model that picks up a refused Claude API request. This matters because, in server-side fallback (beta), an attempt running in fast mode is charged under fast mode pricing. To have a given fallback model run at the standard level, find its entry in the `fallbacks` field and give the `speed` setting the value `null`:

```json
"speed": null
```